Ruby developers who wanted to handle batches of messages through Anthropic's SDK, and to delete a batch, received both capabilities on 2025-04-08. On that date the Anthropic Ruby SDK shipped an alpha that covered the Message Batches API along with its endpoint for deleting a message batch. The release that carried this support was anthropic-sdk-ruby 0.1.0-alpha.1.